Gardeners using a houseplant care app type questions such as "why are my leaves yellow?", and the app answers them with `claude-haiku-4-5-20251001`. Users now want to attach a snapshot of the plant. The developer has sketched a router that sends text questions to the current model and photo questions to some other, picture-capable model, and is trying to work out which one that should be.

The router is unnecessary. Vision, meaning image input, is available on every Claude model, so `claude-haiku-4-5-20251001` can take the photo itself. The same is true of `claude-sonnet-5-6`, `claude-opus-5-6` and the rest of the lineup. The app keeps its model name and adds an `image` content block to the user message in its Messages API request. Accepted file types are JPEG, PNG, GIF and WebP. What varies is the platform: some cloud platforms accept only base64-encoded images.